The Mintlify Assistant is the question-answering part of Mintlify, a knowledge platform that companies use to share documentation. Readers can ask it questions about a company's docs, and the answers it returns link to the pages behind them. Claude powers the assistant, and Mintlify's Claude Marketplace listing presents this capability under the name "Assistant answers".